**Making postmortem drafts follow the team's format**

For a postmortem draft to land in a team's own sections, severity scale, and action-item format, Claude Cowork needs the team's template as context. The template, severity definitions, and guide to blameless language can stay attached to the work instead of being left behind. The way to do that is to create a project from the incidents folder.